Three departments at a bank have sent their chief technology officer three different requests. The analysts want something they can open and use, the engineers want help modernizing old software, and the trading desk wants AI built into its own system.

Each request maps to one of the three main ways to deploy Anthropic's Claude for Financial Services:

- Ready-made apps, such as Claude Enterprise and Claude for Microsoft 365, suit the analysts.
- Claude Code, the coding agent that works in the terminal, is for engineering teams, including updating legacy systems.
- The API is for building Claude into a firm's own trading, risk, KYC (know your customer), and underwriting systems, which answers the trading desk.

On the API route, Anthropic also describes building agents that prepare KYC and underwriting work for a team's review.